`allowed_step_up_scopes` is an optional list field, with no default, in an `agent_identity.wag.authorization_servers` entry on a self-hosted Claude Managed Agents server. It names the values beyond a credential's scope that an MCP server can request by returning an `insufficient_scope` error. The effect is broad: provided the OAuth authorization server allows it, any MCP server under that entry can add the listed values to any agent's token, and no person approves the addition.